A trailing slash changes which paths receive a Claude Tag credential. Without it, `/v1/data` also catches `/v1/data-2`, since any path beginning with that text qualifies. With it, `/v1/data/` covers what lies underneath and excludes the bare `/v1/data`. To cover all paths, leave the list empty; a JSON `null` is stored as an empty list as well. The field holding these entries is `path_prefixes`, in the beta Claude Tag API for Claude Enterprise organizations. Restrict the secret on the service's side also, because this field is no substitute for the permissions set there.